A systems administrator's company signs users in through AD FS, where the relying party is identified by a `urn:…` value instead of a web address. He needs Claude Desktop to send that identifier during sign-in.

Claude Desktop v2.9939.2 (2026-09-24) allowed this in the `resource` field of `inferenceIdpOidc` and `inferenceGatewayOidc`, the managed OpenID Connect sign-in objects. Besides a web address, `resource` accepted an identifier with a scheme of its own, which goes to the identity provider exactly as written. A value with no scheme is still sent as `https://<value>`.

Rollout order matters. Earlier releases accept only a web address in `resource`, and when they meet such an identifier they ignore the entire sign-in object, not just that field. He should deploy the `urn:` value only after every device has updated to v2.9939.2 or later.